An agent, team or brokerage that handles its leads and deals in Follow Up Boss, kvCORE or Lofty has a matching plugin in the Claude marketplace on claude.com. Those are the three products in which, by its listing's description, the plugin works real estate leads and deals. The name of the plugin is Zapier for Real Estate.